**Does Claude just skip a document whose file ID has expired?** *Our Java service stores Files API IDs and reuses them in messages for weeks. I assumed a stale one would be ignored and the rest of the request would go through.*

No. A Claude API message that references an expired Files API file fails. This matters for any file uploaded with `expiresInSeconds`, the `FileUploadParams` setting in the Claude Java SDK that gives a file a lifetime of 3,600 to 7,776,000 seconds from upload.

That expiry can't be changed later, so choose a value that covers the weeks you plan to reuse the ID. To see when a file expires, read `expiresAt()` on its `FileMetadata`; the `Optional` is empty if there's no expiry. Use `client.files()` with no beta header, on SDK 2.56.0 or later.